`wix-stores-email-automations`, a skill in the Claude marketplace plugin WiX Stores Sales & CRO - Automations.app, plans permission-based flows for Wix Stores that are tied to a storefront URL. It covers four flow types: welcome, abandoned-cart recovery, post-purchase and win-back. Its description says to use it for Wix Automations triggers, delays and exits, and for duplicate-flow QA (quality assurance).